A startup founder's team helped get a Model Context Protocol (MCP) add-on approved once, and he assumes that approval lets them declare it finished whenever they like.

SEP-3392 (Extension Lifecycle, Final, created 2026-09-25) requires a second Extensions Track SEP, MCP's formal proposal, to move from Beta to Stable. Stable promises that behavior is fixed within a protocol revision, so the Core Maintainers first judge the evidence from Beta: real usage, independent implementations and conformance.

An Extension Maintainer or the Working Group submits it. It must show real use through the known-implementations list and two independent, interoperating implementations, at least one client-side and one server-side. It also carries a conformance scenario meeting SEP-2484, unless the extension has no observable protocol behavior.

Beta is required first so that real usage comes while change is cheap, though the Core Maintainers can waive that requirement.